**Q: I'm new to OAuth and building an MCP client that should connect to lots of servers I've never dealt with. One partner did set us up in advance, though. Which registration approach fits?**

You have two situations, and the MCP (Model Context Protocol) authorization specification, version 2026-07-28, matches a mechanism to each. For servers with which your client has no prior relationship, choose Client ID Metadata Documents: your client identifies itself with an HTTPS URL that points to a JSON metadata document. This is the most common scenario in MCP. For the partner, use pre-registration, which is meant for a client and server that already have a relationship. There the client uses static client information, such as a client ID issued for that authorization server.